**Four thinking types reported per model**

Four thinking types are reported for a model by the beta Models API on the Claude platform: `enabled`, `disabled`, `adaptive` and `between_tools`. Each one is a `BetaCapabilitySupport` entry, meaning an object with a `supported` boolean, and the four sit together in a field called `types`, whose type is `BetaThinkingTypes`. Next to `types` is a `supported` boolean for thinking overall. The object made of those two fields is `BetaThinkingCapability`.